# Design note: how counts aggregate in a group adoption dashboard

**Context.** The dashboard shows quarterly Claude adoption per RBAC group for a Claude Enterprise organization. Its data comes from List User Activity (`GET /v1/organizations/analytics/users`), a beta Claude API endpoint called with a `read:analytics` key. Requests use `group_by[]=rbac_group_id` for group rows and `starting_date` for date-range mode, in which each row covers the whole window.

**Active members.** The dashboard takes `distinct_user_count` from the range request and does not add up daily responses. The API recomputes this field as an exact distinct count of the group's active members over the window. It is set only on grouped rows, so the per-member view, where it is null, hides the column.

**Claude Code sessions.** On aggregated rows and over a range, `claude_code_metrics.core_metrics.distinct_session_count` is a sum of per-day distinct counts. The dashboard shows it without adjustment, since a session essentially never crosses from one UTC day into the next and the sum therefore matches the true distinct count in practice. The value may be null.

**Claude Code artifacts.** `claude_code_metrics.core_metrics.artifacts_created_count` is exact over any window, because each artifact is credited once, to the day a session first saved it. The chart carries a label for windows that reach back before 2026-08-17, since those earlier days report 0.

**Claude Tag.** The dashboard does not reconcile `claude_tag_metrics` against the Claude Tag counts from `/summaries`. These rows cover Slack activity only by users who linked a Claude account, while unlinked Slack users appear only in `/summaries`, so the totals don't add up to each other. On deployments without Claude Tag reporting the field is omitted, and the panel is hidden.